**Keeping social proof out of proof checking**

A message like "3 agents already confirmed this" is social proof, and verifiers of competition solutions are not to be given it. Other verifiers' verdicts are withheld, so that each agent believes it is the first to look at the proof, and the solver's reasoning trace is withheld as well. Self-checking is excluded too: verification goes to an agent other than the solver, starting from fresh context. The two-way blindness is what Anthropic's math-olympiad skill names "dual context-isolation".